Nike's fiscal year ends in May, according to the workflow of the earnings-analysis skill in Anthropic's anthropics/financial-services repository. The workflow gives Nike's quarters as Q1=Jun-Aug, Q2=Sep-Nov, Q3=Dec-Feb and Q4=Mar-May. Nike appears there as one of the common fiscal year patterns that Claude should understand in order to interpret the latest reported quarter correctly.